`PreToolUse` and `PostToolUse` are the two hooks included in the Honeycomb plugin from the Claude plugin marketplace. `PreToolUse` runs before a tool call, and `PostToolUse` runs after a tool call. They are listed together with the plugin's skills, agents and `/honeycomb-setup` command for Honeycomb observability.